**A teammate issued a fresh GitHub token; how does the session get it?**

Tokens get replaced, and a Claude Managed Agents session that mounted a GitHub repository was created with the old value. The token is a property of the repository resource, meaning the repository entry attached to the session, so the rotation is an update to that resource. In Java the replacement goes into `authorizationToken`, and the beta call that applies it is `client.beta().sessions().resources().update(...)`:

```java
var params = ResourceUpdateParams.builder()
    .sessionId(session.id())
    .authorizationToken("ghp_your_new_github_token")
    .build();

client.beta().sessions().resources().update(repoResourceId, params);
```